A developer at a recipe-planning startup has just had her company's MCP server published in Claude's Connectors Directory, the catalog of MCP servers (connectors) for Claude products. She wants Claude to mention it when someone is in the middle of a chat about planning meals, and she spends an afternoon looking for an opt-in form to make that happen.

The feature she wants is called Suggested Connectors: recommendations that appear inside a chat when a connector is relevant to the user's task. No extra enrollment step is needed, since every directory entry is included automatically. Being listed makes her connector eligible. Eligibility isn't a promise of appearing in every conversation, because a suggestion is shown when it fits what the user is doing. In chat on Team and Enterprise plans, Claude suggests from the connectors that the organization has added.